Before approving a suggested fix, an engineering manager asks who checked it and whether it counts as tested. The Claude Security plugin for Claude Code labels a suggested patch "verified by a panel of agents". The panel has two members. One is the independent verifier. The other is a fresh reviewer who challenges the diff, looking for an attack path the change opens or a route it leaves open to the finding's exploit.

According to the plugin's patch products specification, the trust label the user reads is always this panel verification and never a "tested"/"untested" label. Test coverage is reported separately. When no test in the project's own suite exercises the patched code, `untested` is true, and the manager sees a coverage notice in the patch header and a coverage caveat in `PATCHES.md`, the one-page index.